**Getting live repository state into a command's prompt**

Git status, environment variables and other project state change between runs, so a saved prompt cannot contain them in advance. A Claude Code slash command can collect that information at invocation, ahead of Claude's processing of the prompt, which makes context-aware workflows possible. The mechanism is inline bash execution. Authors who want the exact syntax are pointed by the plugin-dev command-development skill to its reference file `references/plugin-features-reference.md`, whose bash execution section includes multiple working examples to avoid execution issues.